Uploading a file to `/v1/files` from an organization with legacy zero data retention (Legacy ZDR) leaves that file stored until it is explicitly deleted or reaches its configured expiration. The same pattern holds for batch jobs and code execution containers, since all of these depend on stored state. The Claude API lets such requests through unless the feature eligibility table states otherwise, and only the data involved leaves the Legacy ZDR arrangement, following the feature's own retention policy. This is what a "No" rating for Legacy ZDR means.